**Users see "Your organization's policy isn't fully applied" on one SSH host. Fix?**

That message means the host failed the policy check that Claude Desktop 3.6556.1 or later runs in SSH remote sessions. The host's Claude Code managed settings replace your organization's policy unless they say otherwise, so set `parentSettingsBehavior` to `"merge"` in them:

```json
{
  "parentSettingsBehavior": "merge"
}
```

The exception is a host where a `policyHelper` supplies the managed settings. There, add the missing limits to what the helper returns instead. After the check passes, a session still showing the warning appends "Your organization's policy applies on `<host>` again."